**Giving self-hosted Claude Code sessions credentials without baking them in**

Long-lived SSH keys, cloud-provider credentials and over-scoped personal access tokens don't belong in the image of a Claude Code self-hosted runner. Timing decides the alternative. For tokens needed while the session is running, like a push token or an API token, mint them for each session in the wrapper script. The first clone occurs earlier than the wrapper, so it needs either a `checkout` lifecycle hook or the `--use-anthropic-git-proxy` flag; the flag is an option only if all the session's repositories live on github.com. Self-hosted environments are in public beta on Team and Enterprise plans.